When Anthropic has verified a plugin developer's identity, the Claude marketplace shows that developer's plugins under the Verified developer tier. One plugin carrying this tier is Hostinger Connector, which connects Claude Code to Hostinger's remote MCP server for work on websites, domains, WordPress, email and VPS servers.